**The four MCP client credentials provider classes**

`ClientCredentialsProvider` (TypeScript) and `ClientCredentialsOAuthProvider` (Python) authenticate a Model Context Protocol (MCP) client with a client ID and client secret. `PrivateKeyJwtProvider` (TypeScript) and `PrivateKeyJWTOAuthProvider` (Python) authenticate it with a JWT private key. Each official SDK thus offers one provider for each credential format of the OAuth Client Credentials extension. The capitalization differs between languages: `Jwt` in the TypeScript name and `JWT` in the Python name.